Fee handling shows up in two runnable samples of the open-source Claude for commerce blueprint. All-in fee disclosures sit beside a venue map, transfers, waitlists, and timed holds on one storefront, whose merchant portal offers fee-preserving price moves, event pacing, and hold releases adding real capacity; this is the entertainment example. Server-authored fee disclosures join a plan matrix and account context on the other storefront, whose portal protects regulated fees, shows plan mix, and names the lines a price move affects; this is the telecom example. The data in both is fictional.